**Case study: an Owner's session looks hijacked in a Claude Enterprise organization with MCP tunnels**

An organization runs three MCP tunnels. One morning its Primary Owner notices signs that someone else has used a colleague's Owner session. A suspected intruder in an Owner's account or session is one of the cases for the tunnel compromise response, so the response begins. How it proceeds depends on what else is in doubt.

**Version A: only the account is suspect.** Nothing is archived yet. Each of the three tunnels is checked first. A tunnel that has an unknown certificate or token is archived and taken through the later steps, and the others are left alone. If all three come back clean, the Owner stops and tells the engineer who runs the tunnel stack.

**Version B: a tunnel is compromised and the account could be too.** The Owner archives that tunnel. Before the response goes further, the account is secured, and then each tunnel is checked.

**Version C: the intruder may also have reached a cluster.** A suspected intruder in a cluster or host that runs the stack widens the scope to every tunnel with an install there. If two of the three tunnels have installs in that cluster, both get the response. After archiving, a second reason to check each tunnel may apply: the cluster or host could be exposed, and the tunnel's page showed "Use connect tokens for this tunnel" or a **Beta token**.

Version C has a release limit. When a tunnel that has to be checked is on a release before 3.0.0, the organization asks its Anthropic account team for the check and revokes no certificate until then.